An online tutoring startup builds an internal dashboard with one row per kind of Claude traffic for each team's workspace. The row for batch jobs is missing for a workspace that never customized anything, and the team wonders whether batch work is unlimited there.

It isn't. The Rate Limits API's workspace list endpoint, `/v1/organizations/workspaces/{workspace_id}/rate_limits`, shows only workspace overrides by default, and an absent group inherits the organization's limits. A group is a set of limits for a category, such as a `model_group` or `batch`.

Passing `include_inherited=true` fills the gaps. The `data` array then holds one entry for each group that applies to the workspace and has an organization-level value, even when the workspace overrides none of it. A model group applies when the workspace can access at least one of its models. The endpoint belongs to the Admin API and needs Admin API credentials.